**I have the customer's issuer URL saved and a Claude Managed Agents grant whose `iss` matches it. How do I get from that URL to actual public keys?**

With `iss` already matched to a stored customer issuer, which is the precondition for fetching anything, key discovery for a workload authorization grant (a beta feature, available by request) takes three steps:

1. Read `/.well-known/openid-configuration` under the customer issuer URL.
2. Confirm that the `issuer` value in that document equals the customer issuer URL.
3. Fetch the keys from the location in `jwks_uri`.

For the issuer `https://identity.anthropic.com/issuers/iss_abcdefghijklmnopqrstuv`, the first step reads:

```text
https://identity.anthropic.com/issuers/iss_abcdefghijklmnopqrstuv/.well-known/openid-configuration
```

Then verify the grant's signature with the key that the grant's `kid` header identifies.